Thinking type `"disabled"` is incompatible with `block_binding`, the beta object (header `thinking-binding-controls-2026-08-01`) that sets how the Claude Messages API handles replayed thinking blocks whose earlier conversation has changed. Sending the two together returns a 400, and this holds on every Claude model. The following configuration is rejected:

```json
"thinking": {"type": "disabled", "block_binding": {"prefix_mismatch_behavior": "drop_block"}}
```